**Q: Is there a template I can just copy for a Seedance 2.0 R2V segment? Bonus if it covers someone holding products.**

Yes. The QuickDesign skill gives this compact skeleton for Seedance 2.0 Reference-to-Video, where `@Image1` is the first reference image:

```
@Image1 in the same exact setting throughout.
<one-sentence action/state for this segment>.
He/She/The person says: "<verbatim quoted speech for this segment>".
No music score. No subtitles or on-screen text.
Vertical 9:16 format.
```

For multi-product UGC it expands so the product is tied to the second and third reference images:

```
@Image1 in the same setting. The held product matches @Image2 / @Image3 exactly.
<action>. He/She says: "<script>".
No music score. No subtitles or on-screen text.
Vertical 9:16 format.
```

Keep the action to a single sentence and quote the speech verbatim.